**Skills synced from claude.ai: hardening in Claude Code 2.1.228**

Skills synced from claude.ai were hardened in Claude Code 2.1.228 in three ways. They no longer shadow local commands or MCP prompts. Their descriptions are sanitized and labeled. On the user's machine, the body of such a skill doesn't run `!` commands and doesn't expand `@` files. These restrictions are stated for skills that reach Claude Code through the claude.ai sync.